A language school's programmer needs two kinds of signal in his Linux classroom tool. "Turn to the next exercise" should reach the whole class, while "your turn to speak" should reach one student.

One method handles both on the Zoom Video SDK command channel, the in-session path for custom messages between participants. As the Linux example in the Zoom plugin (anthropics/knowledge-work-plugins) shows, the first argument of `sendCommand` picks the audience. `sendCommand(nullptr, msg)` broadcasts to all participants, and `sendCommand(user, msg)` sends a targeted command to one user.

```cpp
// Broadcast to all
cmdChannel->sendCommand(nullptr, msg.c_str());

// Targeted at one user
cmdChannel->sendCommand(userPtr, msg.c_str());
```

The channel object comes from `getCmdChannel()`, and on Linux both calls must be made from the GLib main thread. The example rates the targeted form as riskier, because the user pointer may be stale if that user disconnected.